Five of the nine sections in a Common Room contact profile depend on data having come back: Scores, Recent Activity, Website Visits, Spark Profile (built from Spark, which supplies a persona, background and influence signals) and Segments. They sit in the middle, after Overview and Details and before Account Context and Conversation Starters. This layout, titled "[Contact Name] — Profile", is the template that the contact-research skill gives Claude in the partner-built Common Room plugin of anthropics/knowledge-work-plugins.